Claude-issued auth (beta), part of Enterprise-managed auth on Claude's Team and Enterprise plans, leaves a connector already connected the first time a user needs it. No sign-in page or consent screen appears. The exception is a user whose email doesn't match an account in the connected service: that person isn't connected automatically and sees the usual Connect prompt. Before announcing the connector to the organization, admins should ask two or three users to confirm that it's connected and to run a real request.